**Q: I'm not a lawyer, but I run our AI reviews. Will the aia-generation skill let me mark an assessment approved?**

Only after a gate. Before sign-off, meaning marking Status: APPROVED, the aia-generation skill (ai-governance-legal plugin, anthropics/claude-for-legal) tells Claude to read `## Who's using this` in the plugin's CLAUDE.md. If the role is Non-lawyer, Claude is to ask whether you have reviewed the AI impact assessment (AIA) with an attorney. The stated reason is that certifying has legal consequences: the AIA "becomes the record the company relies on if a regulator or affected party asks how this use case was assessed."

The skill says not to proceed past the gate without an explicit yes. DRAFT assessments prepared for attorney review do not require the gate, while certification does.